The nightly job that Priyanka runs attaches a shared toolkit folder to Claude Code with `--add-dir`. After she trimmed which settings the job reads, the toolkit's skills, commands and subagents all vanished, though the flag itself never changed.

The cause is the setting source. Skills, commands and subagents from any directory added with `--add-dir` arrive through the `project` setting source. Once `project` is excluded, whether by `--setting-sources` on the Claude Code CLI or by `settingSources` in the Agent SDK, none of the three loads from the added directory. Priyanka's fix is to put `project` back among the sources that the job includes.

A narrower version of the symptom points elsewhere. If commands and subagents are the missing pieces, she should check for bare mode, which skips the commands and subagents found in flag-added directories.